**Building an admin page in Java that shows a dropdown of agent versions for Claude Managed Agents. What can I pull from each list item for the label?**

Two accessors cover a label well. `version()` identifies which version the entry is, and `updatedAt()` tells you when it was updated. Both are called on the items you get while iterating the agent's version list in the Java SDK's beta namespace:

```java
for (var version : client.beta().agents().versions().list(agent.id()).autoPager()) {
    System.out.println("Version " + version.version() + ": " + version.updatedAt());
}
```

The doubled `version.version()` is only a naming coincidence: the loop variable is one entry, and the method returns its version identifier. Swap the `println` for whatever fills your dropdown.